Wen turned alerts off in Claude Code, yet the script he set up to chime on alerts still plays whenever an installed add-on reports something. He suspects a bug.

This is how `$.ui.notify`, the call a Claude Code mod uses to send a terminal notification, works. When the call reaches a running session, the user's `Notification` hooks run with the type `plugin_notification`. They run even when the call answers `disabled`, meaning `preferredNotifChannel` is `notifications_disabled`, and in a session with no terminal, where the answer is `no-surface`. The `plugin_notification` type tells Wen that a mod caused the run.

No hook runs for a call made before the session starts or while Claude Code is exiting. The hook that the mod called `$.ui.notify` from is left out of that run, so a `classic.Notification` hook that notifies isn't called again for its own notification.